**How to Write Prompts for the `quickdesign` Skill**

These steps follow the prompting rules that the `quickdesign` skill (anthropics/claude-plugins-community) gives Claude for the image-edit model `nano-banana-2` and the video model Seedance 2.0 R2V.

1. **Pass each relevant photo separately.** Both models accept more than one `--reference-image` flag. When a user uploads two angles of a product, send both; describing the second angle in words is a regression. Refer to inputs as `@Image1`, `@Audio1` or `@Video1`.

2. **Describe only what is new.** Spelling out a person, wardrobe or product that a reference already shows competes with the visual anchor and causes drift. The skill's model prompt reads:

```
Edit @Image1: change pose to iPhone mirror selfie. Add a white ribbed
tank top + oversized baggy jeans. Sneakers matching @Image2 visible at
the bottom of the frame. Keep face, hair, makeup, jewelry, and
lighting unchanged from @Image1.
```

3. **Edit a supplied avatar when the setting stays the same.** According to the skill, compose-style prompts make `nano-banana-2` render a fresh, AI-looking image that drops the original's lighting, grain and lo-fi authenticity. Use edit verbs instead: `Edit @Image1: add ...`, `Take @Image1 as-is and only change ...` or `Keep every pixel of @Image1 except [region]`. Leave out scene details the reference already contains, and remove quality-upgrade words such as "photo-realistic", "studio quality" and "8K", which trigger regeneration.

4. **Add two lines to video prompts** to suppress the layered music bed and burned subtitles:

```
No music score.
No subtitles or on-screen text.
```

Stop there. Do not enumerate ambient sounds to keep; the skill says Seedance 2.0 generates natural ambient audio unprompted, and over-prescribing it makes the audio feel scripted.